**`claude -p`**

`claude -p "<prompt>"` has Claude Code, Anthropic's command-line coding tool, run a single prompt and print the answer without opening an interactive session. It needs a signed-in account to send the prompt. One use is checking that Claude calls a tool on a registered MCP server. Here the server is registered as `quickstart`, and `--allowedTools` lets its `roll_dice` tool run without a permission prompt:

```bash
claude -p "Roll three 20-sided dice using the quickstart server and tell me each roll and the total." \
  --allowedTools "mcp__quickstart__roll_dice"
```